The `type` and `reason` values inside `input_transformations` form an open set. This Claude Messages API field (beta header `thinking-binding-controls-2026-08-01`) reports dropped or mismatched thinking blocks, and later checks add new values, so parsing code should skip any entry whose `type` or `reason` it does not recognize. The replay script `drop_block_probe.py` knows three reasons: `prefix_binding_mismatch`, `model_binding_mismatch` and `organization_binding_mismatch`. It flags every other reason as `WARN`.